An engineer building a live transcript view runs several helper agents at once. Their messages arrive interleaved, and he has been guessing who said what from timing. The guess fails whenever a helper is resumed later.

Version 0.3.292 of the TypeScript Claude Agent SDK added `agent_id` to the `assistant` and `user` messages that a subagent produces. Two properties make it a dependable key. It equals the `task_id` on that subagent's task events, and it stays the same when the subagent is resumed.

He can therefore open one panel per `task_id` from the subagents' task events and route each subagent message by comparing the two values:

```ts
message.agent_id === taskEvent.task_id
```

Messages from a resumed subagent carry the original `agent_id`, so they land in the panel that already exists.